# Worked example: one List Files call on four platforms

A team's script lists files through the beta Files API (`GET /v1/files`) and has to run on four platforms. Every version ends in `/v1/files` and sends `anthropic-version: 2026-10-21`; the host and the credentials differ.

On the Claude API, an API key travels as a bearer token:

```bash
curl https://api.anthropic.com/v1/files \
    -H 'anthropic-version: 2026-10-21' \
    -H "Authorization: Bearer $ANTHROPIC_API_KEY"
```

Claude Platform on AWS uses a regional host. The request is signed with SigV4 from AWS credentials and names the workspace in a header:

```bash
curl https://aws-external-anthropic.$AWS_REGION.api.aws/v1/files \
    -H 'anthropic-version: 2026-10-21' \
    --aws-sigv4 "aws:amz:$AWS_REGION:aws-external-anthropic" \
    --user "$AWS_ACCESS_KEY_ID:$AWS_SECRET_ACCESS_KEY" \
    -H "x-amz-security-token: $AWS_SESSION_TOKEN" \
    -H "anthropic-workspace-id: $ANTHROPIC_AWS_WORKSPACE_ID"
```

For Google Cloud (Anthropic managed), the project and workspace move into the URL path, and `gcloud` supplies the bearer token:

```bash
curl https://claude.googleapis.com/v1/projects/$ANTHROPIC_GOOGLE_CLOUD_PROJECT/locations/global/workspaces/$ANTHROPIC_GOOGLE_CLOUD_WORKSPACE_ID/invoke/v1/files \
    -H 'anthropic-version: 2026-10-21' \
    -H "Authorization: Bearer $(gcloud auth application-default print-access-token)"
```

Microsoft Foundry places the resource name in the host, adds `/anthropic` to the path, and takes its key in an `api-key` header instead of `Authorization`:

```bash
curl https://$ANTHROPIC_FOUNDRY_RESOURCE.services.ai.azure.com/anthropic/v1/files \
    -H 'anthropic-version: 2026-10-21' \
    -H "api-key: $ANTHROPIC_FOUNDRY_API_KEY"
```

Apart from authentication, List Files defines three optional headers: `anthropic-version`, `anthropic-beta` and `anthropic-workspace-id`. All four commands use the first, only the AWS command uses the third, and none of them sends `anthropic-beta`. The team therefore keeps the version header common and stores the base URL and credential flags per platform.